A front-end engineer at a logistics firm maintains a daily spending chart and wrote code that sorts the days and inserts zeros for quiet weekends. Sorting and inventing missing days are unnecessary with the legacy Claude Enterprise cost report, `GET /v1/organizations/analytics/cost_report` (Claude Enterprise plan, API key with the `read:analytics` scope). Its `data` array arrives oldest first, with one time bucket for each `bucket_width` interval. An interval with no data still appears, with an empty `results` list that the chart can draw as zero.

Every bucket carries `starting_at`, which is inclusive, and `ending_at`, which is exclusive, both in RFC 3339 format. One page holds at most `limit` buckets. With `bucket_width=1d`, `limit` defaults to 7 and can go up to 31, so a month-long chart either raises `limit` or fetches more pages. New integrations belong on `GET /v1/organizations/analytics/cost`.